A ski resort's trip-planning assistant is deployed on Microsoft Foundry, and a contractor hired to stop it losing earlier reasoning starts by copying a setup written for the Claude API. Two questions need answers first: which platform the code targets, and which model it runs.

The model decides whether the preserved-thinking check applies at all. Only models with preserved thinking verify replayed `thinking` blocks against earlier history; today those are Claude Fable 5.2, Claude Mythos 5.2, Claude Fable 5.1, Claude Mythos 5.1, Opus 5.5+, Sonnet 5.5+ and Claude Haiku 5.5.

The platform may be the Claude API, Claude Platform on AWS, Amazon Bedrock, Google Cloud Vertex AI or Microsoft Foundry. Platforms that offer the related betas use the same names but take them differently, so the contractor checks availability and the platform's own documentation instead of assuming that the Claude API setup transfers.